A training coordinator keeps a spreadsheet of staff credentials with a "renew by" column. When adding Claude Academy completion badges, he isn't sure what date to enter, and he expects that each new Claude release might force everyone to requalify.

He can leave that column empty. Claude Academy completion badges have no expiry. A badge records that someone completed a course in the form it had at the time, and the badge's verification page displays the issue date, which he can log instead.

New Claude versions bring no required re-certification. When a course is substantially updated, employees are welcome to take it again if they want the newer material, but doing so is their choice.